**Q: First time here. What should I have ready before I write a program that runs a Claude agent's slow tool in the background?**

That pattern is called async tools, part of Claude Managed Agents, which is in beta. Three things need to be in place before you write the client:

1. The latest version of the SDK.
2. A credential that the SDK can find. Your CLI sign-in is one example.
3. An agent environment.

Once those are ready, you create an agent with a custom tool, create a session for it with async tools turned on, and write the program that reads the session's events. In Python, you can construct the client as `Anthropic()` with no arguments, since the SDK locates the credential.